**I have `effortLevel` in my Claude Code settings but want to turn it up for one hard problem. Will a flag overwrite my saved config?**

Your saved settings stay untouched. The `--effort` flag sets the effort level for the current session only and doesn't persist:

```bash
claude --effort high
```

On the main conversation's model, it overrides the `modelSettings` and `effortLevel` settings for that session. The options are `low`, `medium`, `high`, `xhigh`, `max`, and `ultracode`. Which of those levels are available depends on the model you're using, so not every option applies to every model, and `ultracode` also requires Claude Code v2.1.203 or later.